A general counsel has to assign reviewers and needs to know how much checking a freshly built contract table will take. Step 6 of the `/tabular-review` skill in the corporate-legal plugin (anthropics/claude-for-legal) has Claude give a one-screen readout once the table is written. It reports the document count, the column count and the rows completed. It counts three cell states per column: `not_present` (clause absent), `unclear` (hard to classify) and `needs_review` (a human must decide). Those counts are the verification workload. The readout names any column where the normalization pass, the consistency check on the finished table, flagged more than 10% of rows, and it says where the output files are. It also reminds the reader that every cell is a lead, not a finding, and needs verification before it informs a rep, a schedule or a memo.